Behavioral advertising should be prohibited without verifiable parental consent in any Data Processing Agreement that covers COPPA data, meaning data from children under 13 gathered by an operator whose online service is directed to children or who has actual knowledge. Such an agreement also has to limit retention, provide machinery for deletion on request, and pass the verifiable-parental-consent requirement through. This four-part list is the position of dpa-review, a skill shipped with the privacy-legal plugin in Anthropic's claude-for-legal GitHub repository.